**What URL and headers fetch a CSV that Claude generated in a chat? I only know the path for user uploads.**

Swap one path segment. In the Claude Enterprise Compliance API, an ID from a message's `files` array downloads from `https://api.anthropic.com/v1/compliance/apps/chats/files/{id}/content`. An ID from `generated_files`, the array of files Claude created through tool use, uses the same path with `generated-files` where `files` was:

```bash
curl --fail-with-body -sS \
  "https://api.anthropic.com/v1/compliance/apps/chats/generated-files/claude_gen_file_01TbR8wAcCeFhJkLnPqStUvX/content" \
  -H "x-api-key: $ANTHROPIC_COMPLIANCE_ACCESS_KEY" \
  -H "anthropic-version: 2026-10-21" \
  --output "requirements_summary.csv"
```

The headers are the same for both paths: your Compliance Access Key goes in `x-api-key`, alongside `anthropic-version: 2026-10-21`. The key needs the `read:compliance_user_data` scope, and a call made with an Admin API key returns 403 Forbidden.